Kwame coordinates volunteers for a food bank, and he remembers that someone wrote about a delivery van weeks ago but cannot find the exchange in his agent's mailbox. That mailbox runs on AgentMail, a Claude marketplace connector that gives AI agents their own inboxes. AgentMail offers full-text search across threads and messages through two tools, `search_threads` and `search_messages`, so the agent can look for the word "van" in either. A thread is a full conversation, and the connector lets an agent list, read, label and delete threads. Its thread tools are `list_threads`, `get_thread`, `update_thread` and `delete_thread`. Once the search turns up the van conversation, the agent can read it in full, label it for later, or delete it when it is no longer needed.